Before Claude can create or edit motion designs in Jitter, the user has to grant it write access to their files. That permission is approved during an OAuth sign-in, along with access to the files generally, and the sign-in depends on already having a Jitter account. These are the connection requirements of the Jitter connector in the Claude marketplace, whose listing adds that Claude's actions are limited to files in the user's own account.